Cancellation in the Anthropic Rust SDK (beta) works by dropping a value. A stream opened with `client.messages().create_stream()`, which delivers Claude API events as they arrive, is cancelled when the program drops it. The rule is not limited to streaming: any other request that hasn't finished is cancelled the same way. This snippet reads one event and then cancels the rest of the stream.

```rust
let mut stream = client.messages().create_stream(params).accumulate().await?;
let first = stream.try_next().await?;
drop(stream);
```